A board-game publisher spelled out what a clean rulebook must contain, then asked an agent to reconcile the rules of twelve expansions. Forty minutes in, nothing has been scored against those criteria, and the developer is about to submit them a second time.

Nothing has been lost. In Claude Managed Agents (beta), those criteria are an outcome, set with `user.define_outcome`. The reconciliation is a workflow run, a background execution of a program the agent wrote to direct many agents. No outcome evaluation starts while any workflow run is open, and that holds whether the run is running or idle.

The turn in which the agent reads the run's result can start an evaluation. So watch for `workflow_run.status_ended` on each open run before expecting one. The agent may also start another run on reading a result, and evaluation is held back while that one is open too.